**Resumable Messages combined with other features**

Resumable Messages, a beta Claude API feature (header `resumption-2026-10-08`) that continues an unfinished turn from a resumption token, sets its own rules for four areas: the SDK, tools, message threads and the Message Batches API. Threads show how specific these rules are. When a turn on a message thread is unfinished and has no usable token, the application sends the full conversation in a new create request, unless it only adds a `user` message. If that request returns `thread_not_found`, it also sends the full conversation in a new create request.